Turning off Security posture in claude.ai leaves existing attestations in storage. The same is true when the feature is not available to an organization. In both situations Anthropic keeps the fields of each attestation (such as the control and its value) and keeps the comment (the saved written answer). For as long as either situation lasts, nobody can see attestations or comments on the Security posture page, and nobody can clear them there.